Is the key unusable, or is it the wrong key for this Compliance API request? An unknown, deactivated or expired key has to be re-enabled or replaced, and the API signals that with 401 Unauthorized. A key that lacks a scope or is of the wrong type calls for a new key with that scope or a key of the right type, and the signal is 403 Forbidden. Organization settings that refuse a project or file delete can produce a 403 as well. Retrying either status unchanged is not the fix.